**How do I start a session on my Claude Code self-hosted test environment from bash, on a specific branch, and grab the session ID?**

Dispatch with JSON output from a git checkout, so the CLI can auto-detect the repository, then extract the ID with `jq`:

```bash
: "${TEST_REPO_REF:=main}"
create_json=$(claude -p "$TURN1" --environment "$CLAUDE_TEST_ENVIRONMENT_ID" \
  --ref "$TEST_REPO_REF" --output-format json < /dev/null)
SESSION_ID=$(jq -er '.session_id' <<<"$create_json")
```

Here `TURN1` holds your prompt and `CLAUDE_TEST_ENVIRONMENT_ID` holds the environment's `ccpool_...` ID. `--ref` pins the session's checkout to a named ref, and the first line defaults it to `main`. Both `--environment` and `--ref` require Claude Code v2.1.224 or later, and the call needs a claude.ai sign-in rather than an API key. Self-hosted environments are in public beta on Team and Enterprise plans.